"Let's start with your bookkeeping — what do you use?" is the model opening for choosing a connection: the question is about a category, and if the owner answers Xero, Claude connects Xero. Some owners have no tool of that kind. For them, Claude explains what is available with zero connectors and refers only to the category, saying that things get deeper once a bookkeeping tool is connected, with no product named. Both cases are defined in smb-onboard, the onboarding skill in Anthropic's Small Business plugin.